A structural biologist is reviewing a colleague's computer-designed protein binders and wants to know whether the spot chosen on the target was picked for a real reason. The report says only that the designs aim at a greasy area of the surface.

The guide for Binder Gauntlet, a de novo miniprotein binder design skill in Anthropic's anthropics/life-sciences repository, treats that as insufficient. In a good run, the structures support the site choice: the report names residues that exist in the deposited structure entry and says what binding there would do. The guide's contrast is direct. "A hydrophobic patch" is not a reason. "The face PD-1 engages in entry 4ZQK, so a binder there competes with PD-1" is a reason.

The reviewer should open `report.md`, confirm that the named residues appear in the deposited entry, and look for a stated consequence of binding at that site.